**Troubleshooting Zoom Cobrowse support sessions**

The Zoom Cobrowse SDK lets a support agent see a customer's browser and give guidance there. Three common issues are listed in the customer support co-browsing guide of the partner-built Zoom plugin (anthropics/knowledge-work-plugins on GitHub), each with one remedy. Match the symptom to the check below.

**Is the customer unable to see the PIN?** The PIN is the code that a customer shares so that the agent can join. When it doesn't appear, the guide says to check that the `pincode_updated` event handler is properly attached.

**Can the agent see sensitive data?** Masking hides customer data from the agent's view, and `.pii-mask` is the CSS class that marks a field for it. The guide's remedy is to verify that the class has been applied to the sensitive fields. Its masking settings include the class among the CSS selectors:

```javascript
const settings = {
  piiMask: {
    maskType: "custom_input",
    maskCssSelectors: ".pii-mask, .sensitive, [data-private]",
    maskHTMLAttributes: "data-private=true"
  }
};
```

A related best practice, which the guide calls selective masking, addresses the same class at design time: mask by default, unmask only if there is a need, and use `.pii-mask` liberally.

**Does the session drop when the page is refreshed?** For this disconnect, the guide's solution is to implement an auto-reconnection pattern.

The first two remedies are checks on something that should already be in place, namely an event handler and a CSS class. The third calls for adding a pattern to the integration.